The Astravue App for Claude names its tools with the prefix `astravue_`. Its creation tools include the following:

```
astravue_create_task
astravue_create_subtask
astravue_create_personal_task
astravue_create_project
astravue_create_space
astravue_create_tag
astravue_create_task_status
astravue_create_checklist_item
astravue_create_filter
astravue_create_custom_field
astravue_create_custom_field_option
```

Each of these names begins with `astravue_create_` and ends with the kind of item it concerns, such as a task, a project, a space, or a custom field option.